**Continuing a trace into a separate tool server**

A farm-management assistant lets Claude query weather and soil data through an MCP server that the same team maintains. The server records its own spans, but they land in unrelated traces.

With Anthropic SDK OpenTelemetry tracing, the SDK's tool span is the current span for as long as the SDK is calling an MCP tool. If the MCP client library puts the trace context in `_meta`, and the server reads it from there, the server can add its spans to your trace beneath that tool span.

Whether that happens depends on the client library. The Python `mcp` package sends the context from version 2.0 onward, and so does the C# `ModelContextProtocol` package. The MCP SDKs for TypeScript, Go, Java, Ruby, and PHP do not send it on their own.